**Terse question:** Self-hosted Claude Managed Agents rollback. How do I switch off automatic deletion of idle workspaces? One Kubernetes install, one Docker Compose install.

**Answer:** The feature is idle cleanup, which deletes an idle session's `/workspace` files, and you disable it by setting its limit to `0`. Write down the new release's value first so that you can put it back later.

- **Kubernetes:** note any `dispatcher.retentionDays` value in the new sandbox values files, then change it to `0` in each old and new file that sets it.
- **Docker Compose:** note any `CMA_SANDBOX_WORKSPACE_KEEP` value in the new `.env`, then put this line in both `.env` files, adding it where it's missing:

```bash
CMA_SANDBOX_WORKSPACE_KEEP=0
```

Editing both releases keeps cleanup off whichever one you start.